Ask two questions before placing a Claude sign-in button somewhere new. Can the callback get back to the device where the sign-in began? In a chatbot it can't, so no sign-in should begin there. Does the page work out which chatbot or app user is visiting from a forwardable item, like a URL token or a code that the chatbot or app issued? If so, leave the button off that page as well. Both restrictions come with Sign in with Claude, which is in beta.